**Which icon begins a spoken conversation in the Claude mobile app**

In the Claude app for iOS and Android, the text input field shows a microphone icon with a sound wave symbol beside it. For a conversation in which the user speaks and Claude answers aloud, the sound wave symbol is the one to tap. The user then picks a voice for Claude and begins talking. That sound wave symbol is the icon for voice mode.